**Keeping `createServer()` cheap**

`createServer()`, the factory that builds an `McpServer` in v2 of the MCP TypeScript SDK, should be kept cheap, according to the mcp-builder skill's Node/TypeScript v2 guide. The guide's method is to create API clients, connection pools, caches and configuration once at module scope, outside the function, and have the code inside the factory close over them. The factory itself still builds a new server and registers its tools, and behind `createMcpHandler(createServer)` it does so once per HTTP request.